**How is that block-style context meter in the multi-line Claude Code status line example drawn? Is it a widget I turn on?**

In that example it is plain text that the script assembles and prints. The bar is 10 characters wide. The script reads `context_window.used_percentage` from the JSON on stdin, uses 0 if the value is null, and truncates it to an integer. Integer division by 10 gives the count of filled `█` blocks, and `░` characters pad the remainder. In Python:

```python
import json, sys

data = json.load(sys.stdin)
pct = int(data.get('context_window', {}).get('used_percentage', 0) or 0)
filled = pct // 10
bar = '█' * filled + '░' * (10 - filled)
print(f"{bar} {pct}%")
```

At 47% usage, this yields four filled blocks and six empty ones.